Does letting Claude think between tool calls rule out zero data retention, also called ZDR? It does not: on the `/v1/messages` endpoint of Claude Platform, this kind of reasoning is ZDR eligible. The caveat concerns Covered Models, to which restrictions apply. The feature that holds this eligibility is interleaved thinking, which lets an agent adjust its plan to what its tools return.